**Q: The customer's S3 bucket is registered and their profile is approved. I automate everything, so what goes in the request that creates their workspace?**

For Enterprise Frontier Safeguards (EFS) on Claude Platform, send the Admin API create-workspace request with a credential that can attach storage, and fill in these fields:

| Field | Value |
| --- | --- |
| `user_profile_id` | The customer's user profile ID |
| `safeguards_storage` and `transcripts_storage` | The registered customer bucket, in both |
| `external_key_id` | The customer's key, only if you registered one |

The same fields apply to Google Cloud Storage buckets. The credential isn't the one used for onboarding calls. The customer link and any key attachment are permanent, and during the beta you should speak with your Anthropic account team before attaching the bucket.